Before recommending an approach to his manager, a data scientist on an advertising team wants to watch a policy-checking pipeline score every labeled example that ships with it. He has Anthropic's claude-cookbooks repository checked out and its dependencies installed.

The content policy enforcement cookbook includes a script for this, `evaluation/run_eval.py`. It runs the whole pipeline against the labeled samples in all three of the cookbook's domains: ad creatives, marketplace product listings, and comments and reviews. Together those make up the full 22-sample evaluation.

The command is run from the `capabilities/content_moderation/` directory:

```bash
# from capabilities/content_moderation/
python evaluation/run_eval.py
```

He has a published figure to compare against. The cookbook's README reports that the pipeline gets 21 of the 22 decisions right, with one miss on a borderline comment from a new account linking its own blog.